**I keep walking away from long Claude Code runs and coming back to find it stuck waiting on me. Can my phone tell me?**

It can. The setting is `inputNeededNotifEnabled`, and it sends a push notification to your phone when a permission prompt or a question needs your input. It's a Boolean, unset by default, and accepted in user, project, local, or managed settings:

```json
{
  "inputNeededNotifEnabled": true
}
```

For a local session there is a condition: Claude Code sends these pushes only while Remote Control is connected. Notifications follow the value saved to your account, which you save by changing the **Push when actions required** row in `/config`. Mobile push notifications also have setup steps of their own to complete.